Admins who want Claude's Slack search confined to the public channels Claude has been added to gained a control for this in the Claude Code 2.1.283 release. The limit is set for an organization, a workspace or a single channel. It is a Claude Tag admin setting, and its name is "Channels Claude can search".